Claude Mythos 5 (`claude-mythos-5`) succeeded the invitation-only `claude-mythos-preview`. It ran no safety classifiers, so `stop_reason: "refusal"` does not occur on it. Its own successor, Claude Mythos 5.1 (`claude-mythos-5-1`), differs on this point: it runs safeguards that depend on the access program, and code calling it has to handle `stop_reason: "refusal"`. Both models are limited to verified organizations.